**A successful batch submission doesn't confirm the end-customer ID**

Getting a batch accepted by the Claude API proves only that the end-customer ID looks right. Suppose the `uprof_` value came from a different organization than the one submitting the batch. Creation succeeds, and then all of the batch's requests produce `errored` results holding an `invalid_request_error`. Inspect the results to catch it. This format-only check of the user profile ID at Message Batches creation applies except in a workspace that has a user profile attached.